**What happens after a token exchange fails**

When Claude can't obtain an access token from your OAuth 2.0 authorization server, whether the grant was refused or the exchange broke for another reason, the agent's request ends in an error. A pause of a few seconds follows, during which Claude Tag makes no new exchange attempt. A token endpoint that needs a longer break can extend this pause by responding with `429` or `503` and including a `Retry-After` header.